**My C# call to `client.Messages.Create` timed out long before ten minutes. I thought the Anthropic SDK always gave requests ten minutes. What happened?**

Ten minutes is the default for non-streaming requests in the Anthropic C# SDK, but it has a condition attached. If `MaxTokens` on your `MessageCreateParams` is below 20,000, the default timeout is shorter, and it can go down to 30 seconds. A request with `MaxTokens = 1024`, for instance, falls under the shorter default.

When you need a specific limit, set it yourself with the `Timeout` option, either on the client or for one call through `WithOptions`:

```csharp
using System;
using Anthropic;

AnthropicClient client = new() { Timeout = TimeSpan.FromMinutes(10) };
```